Two teams at a travel-booking company each wrote a checking routine called `verify`, one in `../api` and one in `../web`. Kenji's agent adds both folders, in that order, and he needs to allow both routines without renaming either.

In the Claude Agent SDK, these routines are skills (`SKILL.md` directories), and the extra folders are passed through `additionalDirectories` in TypeScript or `add_dirs` in Python. A skill in such a directory receives a prefixed name when its name clashes with an enterprise, personal, or project skill, or with one in a directory added earlier. The `skills` list, which limits what Claude can invoke, must use that prefixed name. With no other `verify` skill around, Kenji writes:

```typescript
const options = { skills: ["verify", "web:verify"] };
```

This behavior requires Claude Code v2.1.309 or later.